**What Claude knows versus how Claude responds in Claude Code**

Wanting shorter answers, a particular format, more or less explanation, or Claude acting as a writing assistant is a preference about the response, and it may be one you later turn off. Claude Code handles it with an output style, a role, tone, and format setting that you can switch at any time, with only one active. Facts that stay true whichever style is on, like build commands and conventions, need a home that is always loaded, and that home is CLAUDE.md.